A `tool_result` content block is the application's answer to a `view` command from Claude's text editor tool. To produce it, the application takes the path out of Claude's tool use request and either reads the file or lists the directory found there. The block is then placed in a new message with the `user` role, and sending that message through the Messages API continues the conversation.